**Needs setup and Ready: deletable storage destinations**

**Needs setup** and **Ready** are the two Claude Console statuses under which a storage destination can be deleted. A storage destination is Anthropic's record of the bucket you use for customer-owned storage in Enterprise Frontier Safeguards (beta). Find its row under **Storage destinations**, open the row menu, and select **Delete**. Your Google Cloud project keeps both the bucket and the grants given to Anthropic.